Skippers at a sailing club plan voyages over many days with an assistant on the Claude API. Its opening message includes a harbor-tips file that every member can edit, and the developer wants to pull that text out of the chats now in progress.

Taking a file or stored memory out of the opening message, or out of `system`, is an edit that invalidates all of the conversation's earlier thinking. On 2026-12-16 this was observed on the Claude API as a 400 with `prefix_mismatch_behavior` set to `"error"`.

If the developer moves the text into a `tool_result` block anyway, all earlier `thinking` and `redacted_thinking` blocks must be deleted too. The deletion happens once, between tool rounds, and is recorded, so that later turns don't send the refused blocks again. New conversations should use the `tool_result` form from the beginning.